# Walkthrough: the life of one approved MCP skill

This timeline follows a host that implements SEP-2640, the MCP Skills Extension proposal (created 2026-04-23, status Final; consult the current MCP specification for later changes). The skill is `skill://pdf-processing/SKILL.md`, and its entry has a `resources` array with a digest for each file.

**Monday: approval.** The user approves the skill. The approval is content-bound, which means it attaches to the entry's `resources` set and not to any retrieved bytes. The host has downloaded nothing yet.

**Wednesday: load.** The host fetches and verifies `SKILL.md` and places it in the model's context. From this moment the host is "acting on" the skill. That state lasts at least until `SKILL.md` leaves context. The host MAY keep the window open longer, never shorter, and it holds the entry it loaded from for the entire time.

**Wednesday: first read.** The model needs `references/FORMS.md`. Two days have passed since approval, and the file is verified now against the approved set. The host caches it, as hosts SHOULD.

**Thursday: second read.** The cached file's digest still matches the current entry, so no fetch is needed. The host can rely on that copy only to the extent it is certain the bytes have not changed since Wednesday's verification.

**Friday: the server updates the skill.** A first read of `scripts/extract.py` fails its digest check, and the host discards the content. To recover from the stale entry it calls `skills/get` for this skill, though `skills/list` would also serve by refreshing the catalog. It proceeds from the returned `resources` set. That set differs from Monday's, so the approval is revoked. Any cached file whose digest no longer matches the new entry must be fetched again.